**Migration notes: handing custom tool execution to the session tool runner (Claude Managed Agents, Python)**

A team that executes custom tools in its own Claude Managed Agents event loop can move that work to the session tool runner, a helper in the Python SDK. The move has four steps.

**1. Upgrade first.** Use the latest `anthropic` SDK. An older runner can run a custom tool call that was denied.

**2. Rewrite each tool as a decorated async function.** The decorator is `@beta_async_tool`, and the function takes the name that the custom tool has on the agent. An agent that declares `"type": "custom", "name": "run_tests"` needs a function called `run_tests`.

**3. Build the runner from the async client.**

```python
from anthropic import AsyncAnthropic, beta_async_tool

@beta_async_tool
async def run_tests(test_path: str) -> str:
    return "All 42 tests passed."

client = AsyncAnthropic()
runner = client.beta.sessions.events.tool_runner(
    session.id, tools=[run_tests], max_idle=None
)
```

`runner.until_done()` is what runs it.

**4. Sort the old loop into what leaves and what stays.**

| Job | Owner after the move |
|---|---|
| Running allowed custom tool calls | Runner |
| Sending those tools' results | Runner |
| Reconnecting the runner's stream | Runner |
| Sending tool confirmations | Your event loop |
| Showing the agent's messages | Your event loop |

The last two rows are why the old loop cannot be deleted. The runner neither confirms paused calls nor displays `agent.message` text, so it is started alongside a loop that the team still writes, now with the async client.